An image meant for display in a user interface can be described in the Model Context Protocol (MCP) with a single required value, the `src` string that points to it. Three further details can be added or skipped: a MIME type override in `mimeType`, usable dimensions in `sizes`, and the intended background in `theme`. In the 2026-07-28 schema, these four fields make up the `Icon` interface.

```json
{
  "src": "https://example.com/icon.png",
  "mimeType": "image/png",
  "sizes": ["48x48"],
  "theme": "light"
}
```